**I'm defining types for Claude API responses. With programmatic tool calling, which pieces show up when Claude's code stops to wait for my tool?**

Programmatic tool calling (code execution tool `code_execution_20260120` or later) pauses the code and returns an assistant response with `"stop_reason": "tool_use"`. The `content` array can hold a `text` block, a `server_tool_use` block carrying the script in `input.code`, and a `tool_use` block for your tool. A `container` object comes with it.

```json
{
  "role": "assistant",
  "content": [
    {"type": "text", "text": "I'll query the purchase history and analyze the results."},
    {"type": "server_tool_use", "id": "srvtoolu_abc123", "name": "code_execution",
     "input": {"code": "..."}},
    {"type": "tool_use", "id": "toolu_def456", "name": "query_database",
     "input": {"sql": "<sql>"},
     "caller": {"type": "code_execution_20260120", "tool_id": "srvtoolu_abc123"}}
  ],
  "container": {"id": "container_xyz789", "expires_at": "2026-01-20T14:30:00Z"},
  "stop_reason": "tool_use"
}
```

Store `container.id`, because the request that returns your result must include it.